# Worked example: a labeled Workspace tied to one user profile

A team wants a new Claude API Workspace for its support bot. The Workspace should be easy to spot in the Anthropic Console, carry a couple of labels, and accept inference only under a single user profile. They call Create Workspace, `POST /v1/organizations/workspaces`, and include the optional `anthropic-version` header. `<USER_PROFILE_ID>` stands for the ID of their profile.

```bash
curl https://api.anthropic.com/v1/organizations/workspaces \
    -H 'Content-Type: application/json' \
    -H 'anthropic-version: 2026-10-21' \
    -H "Authorization: Bearer $ANTHROPIC_API_KEY" \
    -d '{
          "name": "Support bot",
          "display_color": "#6C5BB9",
          "tags": {"team": "support", "env": "prod"},
          "user_profile_id": "<USER_PROFILE_ID>"
        }'
```

`#6C5BB9` is a hash plus six hex digits, seven characters in all, which satisfies the `display_color` pattern `^#[0-9A-Fa-f]{6}$`. The Console uses this color to represent the Workspace.

Both tags map a string to a string, and neither key starts with `anthropic`, a prefix that tag keys may not use.

The last line has lasting effects. Each inference request the bot sends through this Workspace must name the attached profile, and the API rejects requests naming another profile or none. The team cannot later replace or remove the profile, and deleting the profile has to wait until all Workspaces that have it are archived.

The response is a Workspace object with `type` set to `"workspace"`, the new `id`, an RFC 3339 `created_at` timestamp, and `archived_at` as `null`. Its `user_profile_id` holds the profile's ID, where a Workspace with no profile would show `null`.